**What's the smallest change that turns my working Claude cURL request into a streaming one?**

Add `"stream": true` to the JSON body. The URL stays `https://api.anthropic.com/v1/messages`, and the three headers are the same as for a non-streaming Claude Messages API call:

```bash
curl https://api.anthropic.com/v1/messages \
  -H "Content-Type: application/json" \
  -H "x-api-key: $ANTHROPIC_API_KEY" \
  -H "anthropic-version: 2026-10-21" \
  -d '{
    "model": "claude-opus-5-6",
    "max_tokens": 64000,
    "stream": true,
    "messages": [{"role": "user", "content": "Write a haiku"}]
  }'
```

What changes is the reply. Instead of one JSON document, you receive a stream of Server-Sent Events (SSE), so code that reads the response has to handle a sequence of events.